**Telling Claude what a skill does and when it applies**

Fewer than 1024 characters, free of `<` and `>`, must carry two things: a skill's function and its trigger conditions. Phrases a user might actually say help, as do file types where they matter, and key capabilities come after the what and the when. A minimal form looks like this:

```yaml
description: What it does. Use when user asks to [specific phrases].
```

These are the requirements Anthropic's guide to building skills for Claude sets for the frontmatter field called `description`.